**In a Playground plugin code map, does a saved comment only keep the text I typed?**

It keeps more than that. The code map template of the playground skill, from Anthropic's claude-plugins-official repository, says comments should include the context of the component they are about. Each comment is pushed onto `state.comments` as an object with five fields: `id` set from `Date.now()`, `target` holding the node's id, `targetLabel` holding the node's label, `targetFile` holding the node's subtitle (which is its file path), and `text` holding the user's input.

```javascript
state.comments.push({
  id: Date.now(),
  target: node.id,
  targetLabel: node.label,
  targetFile: node.subtitle,
  text: userInput
});
```